Reading a new release of the Ruby library for the Claude API, a maintainer may see that its type definitions were improved while the major version number stayed the same. That is consistent with the package's policy. Improvements to the non-runtime `*.rbi` and `*.rbs` definitions are considered non-breaking by the `anthropic` gem, whose version numbers follow the conventions of SemVer, short for semantic versioning.